A finance chief is weighing a proposal for a new factory because an existing line cannot keep up with demand, and asks whether the old line could be made to deliver more. TAMKO Building Products reported one case where it could. The roofing manufacturer was running out of capacity at its Columbus, Kansas, polyester mat plant and had planned to build another plant. In its customer story with Anthropic, TAMKO said that with AI and Claude it cut restarts on that line by 95%, to about one for every 1.2 million square feet of mat. CEO David Humphreys said the line runs at 95 percent uptime and faster than before. TAMKO no longer needed the extra plant, which avoids about $60 million of capital.